**Forum thread: "I adapted my Bedrock constructor for Vertex AI and nothing works"**

**Original post.** My PHP app uses the official Anthropic SDK on Amazon Bedrock:

```php
use Anthropic\Bedrock\MantleClient;

$client = new MantleClient(awsRegion: 'us-east-1');
```

For Google Vertex AI I wrote the equivalent, and it fails:

```php
$client = new Vertex\Client(awsRegion: 'global');
```

Microsoft Foundry is next on my list. What is the pattern?

**Accepted answer.** Your Vertex line has two separate problems. First, `Vertex\Client` has a private constructor, so `new` is ruled out and you call `fromEnvironment()`. Second, `awsRegion:` belongs to `MantleClient`. The Vertex factory names that argument `region:` and takes `projectId:` with it. Install `google/auth` through Composer, then write:

```php
use Anthropic\Vertex;

$client = Vertex\Client::fromEnvironment(
    region: 'global',
    projectId: 'my-project-id',
);
```

Foundry resembles Vertex in construction: the constructor is private there too. What it requires is different, namely either a `baseUrl` or a `resource`:

```php
use Anthropic\Foundry;

$client = Foundry\Client::fromEnvironment(
    baseUrl: 'https://<resource>.services.ai.azure.com/anthropic/v1',
);
```

**Follow-up from the poster.** My calls say `model: 'anthropic.claude-opus-5-5'`. Where did that prefix come from? A colleague added it long ago.

**Reply.** It is Bedrock's convention. `MantleClient` talks to the Messages-API endpoint on Bedrock, where model IDs carry an `anthropic.` prefix. When your colleague moved the code off `Anthropic\Client`, the client class and the model ID both had to change, and Claude Opus 5.5 got the ID you see.